After a background job fails to launch, a site reliability engineer starts hunting for some way to relaunch a helper process by hand before trying again. Claude Code has reported `background service exited before it became reachable`, meaning the process that hosts background sessions quit before accepting connections.

She doesn't need a manual relaunch. If the message quotes an error line from the service, she fixes the problem that line names. Then she opens the session or dispatches it again, and that next attempt starts the background service afresh.

To find out whether a service happens to be up at this moment, she can run this in a shell:

```bash
claude daemon status
```

The command reports whether a Claude Code background service is currently running.